**What happens at the 24-hour mark of a Claude batch**

Most batches sent to the Message Batches API finish in less than 1 hour, but each one has a 24-hour expiration. If that limit arrives while a request has still not been sent to the model, the request never runs and you are not charged for it. It still receives a result in the batch's output so that it can be identified, and the type on that result is `expired`.